No client letter should leave a law school clinic without clearing review, because sending one is a consequential action. Two things support that rule in the legal-clinic plugin of Anthropic's claude-for-legal repository. The gate itself is the supervision workflow written under `## Supervision style` in `~/.claude/plugins/config/claude-for-legal/legal-clinic/CLAUDE.md`. Backing it up is the Part 0 role check, which confirms that the clinic setup is owned by a licensed supervising attorney. The client-letter skill, which drafts routine correspondence from templates, applies this gate to each letter.